The `launch-review` skill in the product-legal plugin of Anthropic's claude-for-legal repository closes with a next-steps decision tree, a set of branches for what to do after the review. Claude builds it as defined under `## Outputs` in CLAUDE.md, the plugin's configuration file, and customizes the options to what the review just produced. The skill divides the roles in one line: "The tree is the output; the lawyer picks."